# Which permission mode fits the task? A guide for Claude Code in VS Code

In the Claude Code VS Code extension, a permission mode sets when Claude asks for your approval. Changing it takes two clicks: click the name of the active mode at the bottom of the prompt box, then select the mode you want. Match your situation to one of these cases.

**You want to agree on an approach first.** Choose **Plan** and send your task. Claude describes its intentions and waits for approval before it changes anything. Typing `/plan` with the task after it, as in `/plan fix the auth bug`, switches the mode and sends the task in a single step.

**You want to see each change before it lands.** Choose **Manual**. Claude asks before it edits a file and before most shell commands.

**You would rather not approve file edits one by one.** Choose **Accept edits**. Claude then edits most files in the workspace without asking. The word "most" matters, because the mode doesn't cover every file.

**You want actions checked, but not by you each time.** Choose **Auto**. A second model reviews most actions in your place.

Whichever mode you pick, checkpoints let you take back Claude's file edits. In the chat panel, find the message that you sent before those edits and hover over it. Click the curved arrow button that appears, then select **Rewind code to here**. Rewinding has limits: there are things it can't undo, and there are things it can overwrite.